Scripts and Terraform configurations can go on changing Claude Tag settings after an organization owner restricts manual edits, since each Claude Tag API endpoint answers identically in either state. (The API is in beta and open only to Claude Enterprise organizations.) The ones restricted are people working in claude.ai or Slack. This holds even though the claude.ai setting behind the restriction carries the label **API / Terraform read-only mode**.